**Vault credential security fields by SDK language**

`injection_location` and `networking` secure each environment variable credential in a Claude Managed Agents (beta) vault. Some SDK languages spell them differently:

| Field | Java, PHP | C#, Go | Recommended |
| --- | --- | --- | --- |
| `injection_location` | `injectionLocation` | `InjectionLocation` | Request headers only |
| `networking` | `networking` | `Networking` | `limited`, only the hosts the key is for |

Both are set per credential. Self-hosted sandboxes cannot use environment variable credentials.